**Q: Can I get each person's Claude spend per day rather than one lump sum?**

Set `bucket_width` on the legacy `GET /v1/organizations/analytics/user_cost_report` endpoint (Claude Enterprise plan, `read:analytics` key). It accepts `1d`, `1h` or `1m`. A user then gets one row per time bucket in which they had usage, and each row has its `starting_at` and `ending_at` fields populated.

```
GET /v1/organizations/analytics/user_cost_report?starting_at=2026-03-01T00:00:00Z&ending_at=2026-03-08T00:00:00Z&bucket_width=1d
```

Three rules come with it. The `ending_at` parameter becomes required. With `1m`, the range may cover at most 24 hours. Finally, the time bucket counts toward `limit`, the rows-per-page setting, so a single page can hold several rows for the same user.